# Worked example: token rules for a GitHub Actions federation issuer

The documentation for `anthropic_federation_issuer`, a resource in the Anthropic Terraform provider (public beta), registers GitHub Actions as a trusted issuer for the jwt-bearer grant:

```terraform
resource "anthropic_federation_issuer" "example_federation_issuer" {
  issuer_url = "https://token.actions.githubusercontent.com"
  name       = "github-actions"
}
```

Two optional arguments are absent, so a new issuer takes their defaults. `max_jwt_lifetime_seconds` is 3600 (1 hour), and it caps the spread between an assertion's `iat` (issued-at) and `exp` (expiry) claims. `check_jti` is true, so the exchange enforces single use of the `jti` token identifier, which is replay protection.

Four assertions show how those defaults apply:

- **A** has `iat` and `exp` 600 seconds apart. That spread is within the 3600-second maximum.
- **B** has a spread of 7200 seconds, which exceeds the default maximum.
- **C** carries `exp` but no `iat`. Both claims are mandatory, and a missing `iat` is rejected.
- **D** has a 600-second spread and no `jti` claim. The check covers only assertions that carry `jti`, so D is accepted without single-use enforcement.

Allowing the spread in assertion B takes one more line:

```terraform
resource "anthropic_federation_issuer" "example_federation_issuer" {
  issuer_url               = "https://token.actions.githubusercontent.com"
  name                     = "github-actions"
  max_jwt_lifetime_seconds = 7200
}
```

The argument accepts values from 1 to 176400 seconds, which is up to 49 hours.